**`ca.crt` of the signing CA: the file to fingerprint first**

`ca.crt` holds the certificate of a certificate authority (CA). When you replace the CA of a server certificate that you supplied to a Claude Enterprise MCP tunnel, the first step needs one specific `ca.crt`: that of the CA that signed the `tls.crt` now deployed. From that file's directory, print the fingerprint and record it.

```bash
openssl x509 -in ca.crt -noout -fingerprint -sha256 | cut -d= -f2 | tr -d : | tr A-F a-f
```

An Owner later uses this value to find the CA to revoke.